**Our Claude setup is the Anthropic-managed one on Google Cloud. What does the request look like for putting a workspace on a telemetry destination's list?**

On Google Cloud (Anthropic managed), you POST to `claude.googleapis.com` and authorize the call with a gcloud access token:

```bash
curl https://claude.googleapis.com/v1/projects/$ANTHROPIC_GOOGLE_CLOUD_PROJECT/locations/global/claudeOrganization/invoke/v1/organizations/telemetry_destinations/$DESTINATION_ID/workspaces/$WORKSPACE_ID \
    -X POST \
    -H 'Content-Length: 0' \
    -H 'anthropic-version: 2026-10-21' \
    -H "Authorization: Bearer $(gcloud auth application-default print-access-token)"
```

The URL starts with your project and `locations/global/claudeOrganization/invoke`, followed by the Claude API path for Add a Telemetry Destination Workspace. Fill in the destination's `tdst_...` ID as `$DESTINATION_ID` and the workspace's `wrkspc_...` ID as `$WORKSPACE_ID`. No body is sent, which is why `Content-Length: 0` is set. The bearer token comes from `gcloud auth application-default print-access-token`.